**Priority rule: deletion before valid thinking**

The priority rule for Claude models with preserved thinking puts safety and privacy above keeping thinking valid. When a message in a Claude API conversation contains a secret or personal data that you must delete, take the text out of that message and out of each message and summary that repeats it. A compaction block (the summary returned by on-demand compaction) that contains it gets deleted, and you start from a summary of your own. Finally, delete every `thinking` and `redacted_thinking` block located after the text's first appearance.